Kwame inherits a workstation where a shell profile and a settings file give Claude Code conflicting instructions about how long cached context should live. The `promptCacheTtl` setting says `1h`, while `CLAUDE_CODE_PROMPT_CACHE_TTL` says `5m`.

Claude Code picks the prompt cache's time to live (TTL) per request bucket (the main conversation or everything else) by taking the first match in this order:

1. `FORCE_PROMPT_CACHING_5M=1`, five minutes for both buckets
2. The bucket's environment variable
3. The bucket's setting
4. For a subagent's requests, `cacheTtl` in its `experimental` frontmatter field
5. `ENABLE_PROMPT_CACHING_1H=1`, one hour for both buckets
6. The bucket's default

The environment variable outranks the setting, so Kwame's main conversation gets five minutes. Steps 2 and 3 require Claude Code v2.1.242 or later. Step 4 requires v2.1.248 or later, and a `1h` there is ignored while a Claude subscription is using usage credits.